**I'm writing my own HTTP client for the Claude API, since my language has no official SDK. The body I send is obviously JSON, so I figured I could skip declaring a content type. Can I?**

No. `Content-Type` is a required header on raw HTTP requests to the Claude API, and the value to send is `application/json`. Have your client set it explicitly, next to `x-api-key` and `anthropic-version`. A cURL request makes a handy reference to compare your client's output against:

```bash
curl -s https://api.anthropic.com/v1/messages \
  -H "Content-Type: application/json" \
  -H "x-api-key: $ANTHROPIC_API_KEY" \
  -H "anthropic-version: 2026-10-21" \
  -d '{"model":"claude-opus-5-6","max_tokens":16000,"messages":[{"role":"user","content":"Hello"}]}'
```

A streaming request with `"stream": true` sends the same `Content-Type: application/json` header, even though its response arrives as Server-Sent Events.